**Q: Does the ip-legal interview always load my trademarks and other registrations into its portfolio list?**

Not always. The cold-start-interview skill of the ip-legal plugin in Anthropic's anthropics/claude-for-legal repository seeds the portfolio register only if you shared a portfolio export or access to an IP management system. When you did, the register is written to:

```
~/.claude/plugins/config/claude-for-legal/ip-legal/portfolio.yaml
```

If you shared neither, the skill tells Claude to leave a placeholder pointer instead, which the plugin's portfolio tracker can fill in later.